**How to send a PDF to Claude on Amazon Bedrock in Python**

These steps build a user message that asks Claude on Amazon Bedrock to summarize a local file called `earth.pdf`.

**1. Load the file as binary data.** Open it with the mode `"rb"` and read the contents into a variable:

```python
with open("./earth.pdf", "rb") as f:
    file_bytes = f.read()
```

**2. Declare the file type.** The PDF is described by a `"document"` object. Inside it, set `"format"` to `"pdf"`.

**3. Name the document.** The `"name"` field takes the filename with the extension removed, so `earth.pdf` becomes `"earth"`.

**4. Attach the bytes.** The `"source"` field is a dictionary whose `"bytes"` key points to the data from step 1: `"source": {"bytes": file_bytes}`.

**5. Add the instruction.** The content of the user message is a list. Put the document block in it, along with a text block that tells Claude what to do:

```python
content = [
    {"document": {"format": "pdf", "name": "earth", "source": {"bytes": file_bytes}}},
    {"text": "Summarize this document in one sentence"},
]
```

**6. Use the list as the user message's content** in the conversation that goes to Claude.

To work with another PDF, change the path in step 1 and the value of `"name"` in step 3. A file called `budget.pdf` gets `"name": "budget"`, and `"format"` stays `"pdf"`. To ask for something other than a summary, edit the string in the text block.